**Network dropped while I was fetching a Compliance API page. Did the server move my position forward, so that I've now skipped records?**

Your position hasn't moved. A request that fails with a 5xx, a timeout, or a network error does not advance anything, so repeat the same request with the same cursor. A cursor or page token that came from a successfully returned page stays valid for reuse. Switch to the next cursor only once you have stored the page it points past.

Page tokens on the local session endpoints are the exception over longer pauses. Local session message tokens expire 24 hours after the walk's first page, and an older token on the local session list can skip sessions.